A learning and development coordinator at a furniture manufacturer is bringing staff onto Claude in groups: sales first, then purchasing, then the design studio. Her plan so far is one hour-long demo, recorded once and forwarded to each group. She worries that a general demo will not speak to a buyer or a designer, and that later questions will have nowhere to go.

Claude Academy recommends running structured training instead. For each cohort that is onboarded, meaning each group brought on together, admins sequence three formats: kickoff sessions, role-specific workshops, and office hours. Applied to her schedule, sales gets its own kickoff, workshop and office hours, and purchasing and design each get theirs when their turn comes. She can start from "Run structured training" on the Claude Academy page "Set up and govern Claude," which links to "Plan training."